**Organization condition, label and tag: the CMEK link on each provider**

The `org_uuid` condition, the organization label and the organization tag each tie a customer-managed encryption key (CMEK) to your Anthropic organization, and each belongs to one provider:

- AWS KMS: the key policy's `org_uuid` condition lists the organization ID as a UUID, without the `org_` prefix.
- Google Cloud KMS: the key carries the organization label, with the organization ID in lowercase.
- Azure Key Vault: the key's current version carries the organization tag.

A mistake in any of the three makes verification of the key fail.